**Q: I ran `ant auth login` successfully, yet my Claude SDK client seems to be using an old API key. Shouldn't the newer sign-in win?**

It doesn't when `ANTHROPIC_API_KEY` is set. If that environment variable is present, both the SDK and the `ant` CLI use it and skip looking for a CLI sign-in or for Workload Identity Federation, the short-lived token method for CI, servers, and clusters.

Check your code as well. A credential passed directly to the SDK comes ahead of `ANTHROPIC_API_KEY`, so an old key supplied in code would be chosen even over the variable. To have the SDK pick up your CLI sign-in, unset the variable and create the client with no arguments (in Java, with `fromEnv()`).